Sellers upload messy product listings to an online marketplace all day, and Claude converts each into a structured record. A validator script already accepts or rejects every result. The developer currently runs everything at `high` effort to be safe.

Having a check on outputs opens two savings on the Claude Platform. For high-volume work with checkable outputs, Claude Haiku 5.5, the lowest-cost of the newest models Anthropic measured, is the one to try first.

The second saving uses effort, the per-request setting that trades cost for intelligence. Run each listing at `low`, pass it to the validator, and re-run only the failures at `high`. In Anthropic's tests this cost about 40% less than running everything at `high`, with the same pass rate. Those tests are internal and directional, so the developer should compare pass rate and cost on real listings. The approach depends on tests or a verifier.